**Rotated a provider credential? Restart the Claude apps gateway**

After you replace a key, token, or key file for a model provider, a running Claude apps gateway needs a restart to use the new value. The cause is timing: credentials given to an upstream in its `auth` block are loaded when the gateway starts. Workload Identity Federation offers the exception. Its token file can receive a fresh token while the gateway keeps running, and the field naming that file is `identity_token_file`.